Mei's flower-delivery startup keeps a feature switch in its config file. When the switch for letting the agent work during slow courier lookups is off, her Python service still sends the field, with a JSON `null`, and Claude Managed Agents answers the session create with a 400.

The field is `async_tools`, which lets a session's agent carry on while its tool calls run. Its value is an object, and `null` is rejected. When the switch is on, she sends `{"type": "enabled"}`:

```python
session = client.beta.sessions.create(
    agent=AGENT_ID,
    environment_id=ENVIRONMENT_ID,
    async_tools={"type": "enabled"},
)
```

When the switch is off, she can drop the field entirely, since a session created without it gets `{"type": "disabled"}`. The choice is fixed at creation, and she needs the latest SDK, because older versions don't have the field.